A startup making a spreadsheet add-in likes to try early Claude capabilities as soon as they appear. Its biggest worry about buying through AWS is being stuck waiting for a separate rollout each time.

Claude Platform on AWS suits this team because Anthropic operates both it and the first-party Claude API, and it uses Claude API endpoints directly. It has feature parity with the Claude API apart from a published list of feature limitations. Most new features and beta headers become available without a separate integration step.

Opting in to a beta works the familiar way: send the standard `anthropic-beta` header on the request, just as with the Claude API. Since parity has exceptions, the team should check the feature limitations list before building the add-in around a particular capability. Amazon Bedrock, by contrast, follows its own release schedule.